A workshop facilitator asks Claude to work with the shared drawing board from yesterday's session, and the server replies that it has no such tool.

The error reads `Can not found tool: ... in this MCP Server`, code `-32602`. The troubleshooting guide in the partner-built Zoom plugin for Claude explains that the requested tool either does not exist on the active MCP server or the request was sent to the wrong MCP surface. Zoom has separate MCP servers for Zoom MCP, Zoom Docs and Whiteboard.

The guide says to re-run `tools/list`, which shows what the server exposes, and to use the current tool names from that server. Zoom Docs-specific requests belong on the dedicated Docs MCP server. Whiteboard-specific requests, like the facilitator's, are routed to the plugin's whiteboard skill, which the guide links as `../whiteboard/SKILL.md`.